A subscription user who is still inside included usage needs no configuration to get a 1-hour prompt cache time to live (TTL): Claude Code asks for it on the main conversation on its own. For a subscriber spending usage credits, holding on to the 1-hour TTL is an opt-in made with the environment variable setting `ENABLE_PROMPT_CACHING_1H=1`. Weigh the price first, because the rate for 1-hour cache writes is higher.